The scheduling system at a towing company is built on an old in-house framework with no package manager, but it can send any HTTP request. Its maintainer wants Claude to turn dispatcher shorthand into readable job notes and needs the address and headers to fill in.

Claude's Messages API accepts plain HTTP. The method is `POST` and the URL is `https://api.anthropic.com/v1/messages`. Two headers go along whichever credential is used: `content-type: application/json` and `anthropic-version: 2026-10-21`. A third header carries the credential, which is either an API key or an access token from signing in with the `ant` command-line tool. With an API key, the cURL version looks like this:

```bash
curl https://api.anthropic.com/v1/messages \
  -H "content-type: application/json" \
  -H "x-api-key: $ANTHROPIC_API_KEY" \
  -H "anthropic-version: 2026-10-21" \
  -d '{
    "model": "claude-opus-5-6",
    "max_tokens": 1000,
    "messages": [
      {"role": "user", "content": "Rewrite as a job note: flatbed, hwy 9 NB, blue sedan, no keys"}
    ]
  }'
```

Switching to a CLI token changes only the credential line.